Teams that write their documentation in Notion may want Claude to read and update pages, search a knowledge base, or produce summaries for meeting notes. The claude-automation-recommender skill, which scans a codebase and suggests Claude Code automations as part of the claude-code-setup plugin, maps those three uses to one entry in its list of MCP (Model Context Protocol) servers. That entry is Notion MCP, labeled "Notion workspace for documentation".